When a developer contacts support about one particular Claude API call, the message should include the identifier of that call. The Claude API supplies a globally unique one, such as `req_018EeWyXxfu5pfWkrYcMdjWG`, in the `request-id` response header. Code running against Claude Platform on AWS sees two IDs on a response, because that platform places its AWS request ID, `x-amzn-requestid`, next to `request-id`.